A Claude Opus 5.5 orchestrator at `high` effort, delegating to Claude Sonnet 5.5 subagents, reached a mean F1 score of 0.831 for $139 per run on Anthropic's internal defect-search benchmark, which runs on Claude Managed Agents over a corpus larger than one context window. Claude Opus 5.5 alone at `medium` scored 0.827 for $200, so the pairing about matched it while costing 31% less. Against Claude Opus 5.5 alone at `high` (0.850, $236), the pairing scored 1.9 points lower and cost 41% less.